**What if the browser's logged-in account changes after my permission screen renders but before the user allows Claude's connector access?**

Detect it at submission. During sign-up with Claude from a connector (currently beta), your authorization server's permission screen names an account by its email address, and the account that connects has to be that same one. Put the displayed account's ID in the allow form. When the form arrives, compare the ID with the account that is logged in to this browser's session, and carry on with Claude's request only if the two match. If they differ, you have two acceptable responses: show your login page, or show the permission screen again for the account that is now logged in.